**`error_code` identifies the fault, not the tag**

An `error_code` such as `invalid_tag_value` or `unknown_tag_key` from the Claude Admin API's project tags beta tells you what went wrong but not which tag caused it. To find the tag, send the tags one at a time. That method changes the project: each request that the API accepts takes effect, so the project can end up with only some of the tags.